`message_stop` is the last event of a streamed reply from the Claude Messages API. When it arrives, the app has everything Claude sent. It differs from `content_block_stop`, which ends just one content block, a unit holding one kind of content such as text. Receiving `message_stop` does not prove that the answer is finished, though. A reply that reaches the length limit set by the request's `max_tokens` value ends with `message_stop` too, even though that reply is incomplete.